A landscaper keeps his customers and quotes in his head and in a stack of text messages. He has never paid for customer-tracking software and does not plan to, but he keeps losing track of who is waiting on a price.

The crm-autopilot skill in Anthropic's Small Business plugin (GitHub repository anthropics/knowledge-work-plugins) includes a reference for this case, "The Lightweight CRM." A CRM is a record of contacts, deals and activity. The reference says owners with no CRM at all are a large share of the segment, and that telling them to go buy HubSpot is not an answer, since that is the point where the skill would otherwise stop being useful. Claude is told instead to build the owner a CRM in a spreadsheet or Notion and to maintain it exactly the same way.